A QA engineer at a property management company is building a fake server so that tests can run without touching real data. One test covers the step where the app removes a Claude Managed Agents session, and she needs a realistic success reply to return.

The app uses the beta Delete Session endpoint of the Claude API, `DELETE /v1/sessions/{session_id}`. A successful call responds with HTTP status 200 and a body like this one:

```json
{
  "id": "sesn_011CZkZAtmR3yMPDzynEDxu7",
  "session_id": "sesn_011CZkZAtmR3yMPDzynEDxu7",
  "type": "session_deleted"
}
```

Her mock returns 200 with those three fields and puts the same session ID in both `id` and `session_id`, as in this example. The test asserts that `type` equals `"session_deleted"` and compares `session_id` with the ID that was sent. It avoids asserting on `id`, since that field is deprecated.